# Troubleshooting Claude Code Agent Teams: Plans, Commands and Messages

These entries apply to agent teams, the experimental Claude Code feature enabled with `CLAUDE_CODE_EXPERIMENTAL_AGENT_TEAMS=1` (disabled by default). The lead is the main session, and teammates are the instances it spawns. In-process teammates run inside the main terminal.

**A teammate began implementing and nobody reviewed its plan.**
This is expected for a teammate spawned while the lead was in plan mode. If its permission mode hasn't been changed since spawning, Claude Code approves its plan approval request as soon as it arrives. The teammate then takes the lead's current permission mode, or Manual when the lead is in plan mode. To get a review, view a running in-process teammate's session and press `Shift+Tab` to put it in plan mode. The lead then approves that run's plan or returns it for revision, and by default you aren't asked.

**`/model` or `/fast` does nothing while viewing a teammate.**
From an in-process teammate's view, plain text and skills reach the teammate, but built-in commands go to the lead's session. These two commands set the lead's model and fast mode, so they don't run from that view.

**`/compact`, `/clear` or `/rewind` asks for confirmation.**
Each of them acts on the lead's conversation rather than the teammate's, so Claude Code checks with you before running it from a teammate's view.

**An agent gets an error when sending a message.**
The write to `~/.claude/teams/{team-name}/inboxes/{agent-name}.json` failed, and nothing was sent. A full disk or an unwritable mailbox directory can cause this. Plain text and protocol messages, such as plan approvals and shutdown requests, follow the same rule.

**Errors appear about mailbox entries.**
Claude Code found entries that don't match the message format. It removes them from the file and delivers the valid messages.